Dmitri is a freelance carpenter who starts a fresh chat with Claude for nearly every question. He linked Spotify to Claude on Monday, and on Wednesday, opening a new chat, he wondered whether he would have to set up the link all over again.

He does not. Anthropic's Claude changelog, in its entry on everyday app connectors, states: "Once you connect a service, it's available in every conversation." A connector is what links an outside service to Claude, and the connection is not confined to the chat that was open when it was made.

So the Spotify connection Dmitri made on Monday is available in Wednesday's conversation too. If he later connects another of the fifteen everyday apps, such as Thumbtack or Taskrabbit, that service likewise becomes available in every Claude conversation.